Months ago, Anthropic told a translation-workflow vendor that its customers would apply to Anthropic themselves for Enterprise Frontier Safeguards (EFS). A newly hired developer missed that message and has a ticket open to build a screening checklist and to reserve room for clients' safety data in the vendor's storage.

Neither task is needed. EFS, in beta for customer traffic on select models, lets eligible customers use supported Claude models with encrypted prompts and responses kept in a bucket outside Anthropic's review queue. Normally a vendor checks eligibility and marks each customer's user profile, the API record identifying that customer's requests. When Anthropic has said that customers apply directly, the vendor skips both the check and the mark. Each customer also holds their own bucket and key, so their team reviews their Safety Cases. The developer should follow the onboarding steps for a customer who applies to Anthropic.